**Checklist before running an onboarding script on a shared laptop**

This script uses the Anthropic Python SDK and the Claude Platform Admin API to put an existing organization member into a workspace (a compartment for one project or team) and then raise that person's role.

```python
import anthropic

client = anthropic.Anthropic()

member = client.organization.workspaces.members.add(
    "wrkspc_01JwQvzr7rXLA5AGx3HKfFUJ",
    user_id="user_01WxYzAbCdEfGhJkMnPqRsTu",
    workspace_role="workspace_developer",
)
print(member.user_id, member.workspace_role)

member = client.organization.workspaces.members.update(
    "user_01WxYzAbCdEfGhJkMnPqRsTu",
    workspace_id="wrkspc_01JwQvzr7rXLA5AGx3HKfFUJ",
    workspace_role="workspace_admin",
)
print(member.user_id, member.workspace_role)
```

1. **Check both environment variables.** The constructor receives no credential here, so it reads one from the environment. An Admin API key belongs in `ANTHROPIC_API_KEY`, and an access token with the `org:admin` scope belongs in `ANTHROPIC_AUTH_TOKEN`.
2. **Clear the key if the token is intended.** With both variables present, the SDK sends the API key, and the `ant` CLI does the same. Run `unset ANTHROPIC_API_KEY` first.
3. **Check the scope of a personal or service account key.** Either kind can call these endpoints when it is scoped to the organization. The same kind of key scoped to one workspace cannot.
4. **Check what the key's owner may do.** Such a key gains nothing from being sent to the Admin API. It holds the permissions of its user or service account and no more.
5. **Check the first argument of each call.** `members.add` starts with the workspace ID and assigns membership and role together. `members.update` starts with the user ID and takes `workspace_id` as a keyword.
6. **Check the platform.** On Claude Platform on AWS and Claude Models on Google Cloud (Anthropic managed), members and workspace roles are not assigned; the cloud provider's IAM controls access.